A request on Claude Platform that runs code execution or fetches a web page can leave tool data stored at rest. Putting that data under the organization's own key is the job of CMEK (customer-managed encryption keys). Beyond code execution and web fetch, coverage reaches web search, bash, text editor, computer use, browser use, and structured outputs, plus three betas: the MCP connector, the advisor tool, and context management.